Users of Rafael's desktop coding app approve the same test command every morning and keep asking for an "always allow" button. He was about to store their choices in a database of his own.

The Python Agent SDK offers a shorter route. The `can_use_tool` permission callback receives a `ToolPermissionContext` whose `suggestions` field is a `list[PermissionUpdate]` of permission update suggestions from the CLI. Bash prompts can include a suggestion with the `localSettings` destination. Returning it in `updated_permissions` writes the rule to `.claude/settings.local.json`, where it persists across sessions. When `auto_mode_unchecked` is `True`, Claude Code drops returned updates. Below, `ask_user` is Rafael's own dialog.

```python
async def can_use_tool(tool_name, input_data, context):
    choice = await ask_user(context.title)
    if choice == "always":
        keep = [s for s in context.suggestions if s.destination == "localSettings"]
        return PermissionResultAllow(updated_permissions=keep)
    if choice == "once":
        return PermissionResultAllow()
    return PermissionResultDeny(message="Declined")
```